A medical coding specialist has seen requests arrive with bad diagnosis codes and questionable provider details. She asks where an automated reviewer would check each of those items.

In the Prior Authorization Review Skill, from Anthropic's Claude for Healthcare plugin, these checks happen in Subskill 1, Intake & Assessment, and each has its own route. Provider credentials are validated through the NPI MCP Connector (NPI is the National Provider Identifier, and MCP is the Model Context Protocol). ICD-10 diagnosis codes are validated in batch through the ICD-10 MCP Connector. CPT/HCPCS codes take a different path: the skill validates them via WebFetch to the CMS Fee Schedule. Coverage policies are searched through the CMS Coverage MCP Connector, which supplies Medicare policies. Three of the four lookups use MCP connectors, and the CPT/HCPCS check uses WebFetch.